Unless told otherwise, a cloud session in Claude Managed Agents (beta) loads repository skills from the default branch of the GitHub repository it mounts. To have the session read `.claude/skills` as it stood at one particular commit, or as it stands on a different branch when the session starts, name that commit or branch in the `checkout` of the `github_repository` resource. The choice takes effect at session start, the only time the directory is scanned.